Tomás keeps his team's house rules for Claude Code subagents in a text file. One afternoon he wants to add a single extra sentence for one run, so he leaves the file option in his command and types the sentence inline as well. Claude Code refuses the command:

```
Error: Cannot use both --append-subagent-system-prompt and --append-subagent-system-prompt-file. Please use only one.
```

Claude Code accepts only one of these two command-line flags per invocation: `--append-subagent-system-prompt` or `--append-subagent-system-prompt-file`. Supplying both is an error, so they cannot be stacked the way he intended. Tomás has two ways out. He can add the extra sentence to the file and pass only `--append-subagent-system-prompt-file`, or he can drop the file flag and put all the wording into `--append-subagent-system-prompt`.